**After a domain move, sign-in stopped working**

A small software company moved its MCP server to a new domain and left the old address forwarding visitors to the new one. Browsers follow the forward without complaint, yet a developer adding the old address as a connector in Claude sees "Authorization with the MCP server failed."

A server URL that redirects to a different host is one cause of that message. The developer can test the connector URL with a headers-only request:

```bash
curl -sI https://your-server.example.com/your-mcp-path
```

The response should not be a `3xx` redirect to a different host. If it is, the fix is to register the redirect target as the connector URL instead. For this company, that means giving Claude the new domain's MCP address directly and no longer pointing it at the forwarding one.